Wei runs traffic to Claude on Google Cloud's Agent Platform through several Google endpoints and needs to know which key and bucket settings cover each one.

Google-managed data controls, a beta part of the Claude API (`anthropic-beta: google-managed-data-controls-2026-09-01`), set keys and buckets per region. The Google endpoint that a request is sent to decides its region:

- `us` covers the US multi-region endpoint and the regional endpoint of every location whose name starts with `us-`.
- `eu` covers the EU multi-region endpoint and the regional endpoint of every location whose name starts with `europe-`.
- `sg` is the `asia-southeast1` regional endpoint.
- `global` is the global endpoint, wherever Google serves the request.

A request that Wei sends to the global endpoint therefore counts as `global`, even when Google serves it in Europe. Anthropic may add regions, so his code should accept unfamiliar region codes.